**Lesson: the three layers of a Managed Agents environment in Rust**

A cloud environment for Managed Agents (beta) is assembled in Anthropic's Rust SDK from three nested values. Reading them from the inside out makes the code easier to remember.

The innermost layer is the network setting. `BetaLimitedNetworkParams::new()` builds limited networking, and the hosts that the agent needs are listed on it with `.allowed_hosts([...])`.

The middle layer is the cloud configuration. `BetaCloudConfigParams::new()` creates it, and its `.networking(...)` method receives the network value.

The outer layer is the request itself. `EnvironmentCreateParams::new(...)` takes the environment's name, and `.config(...)` takes the cloud configuration. Sending it with `client.beta().environments().create(params)` returns the environment, whose `.id` is the environment ID.

```rust
use anthropic::types::beta::environments::{
    BetaCloudConfigParams, BetaLimitedNetworkParams, EnvironmentCreateParams,
};

// Add the hosts the agent needs with .allowed_hosts([...])
let network = BetaLimitedNetworkParams::new();
let params = EnvironmentCreateParams::new("my-dev-env")
    .config(BetaCloudConfigParams::new().networking(network));
let environment_id = client.beta().environments().create(params).await?.id;
```

Here `client` is a configured SDK client. All three types share one import path, `anthropic::types::beta::environments`, and this follows a pattern across the `anthropic` crate: Managed Agents types sit in the module named after the resource they belong to. A developer who moves on to agents imports from `anthropic::types::beta::agents`, and one who calls `client.beta().vaults()` imports from `anthropic::types::beta::vaults`. The pattern tells you which module to open, while the precise type and method names should be confirmed in the crate's `api.md` and source rather than inferred.